# How to Send a Text or Email with Claude on iOS

The Claude iOS app can write a message and pass it to a messaging or email app, ready for you to send. This works on all Claude plans.

## Steps

1. **Ask for a draft.** For example: "Draft an email to my manager explaining that I'll be late to the morning meeting due to a doctor's appointment."
2. **Read the preview.** Claude prepares the message and displays it in the conversation as a message card.
3. **Tap the card.** Messages or Mail opens with the content already filled in.
4. **Edit if needed.** Check the pre-filled text and change anything you want.
5. **Send it yourself**, the same way you send any other message.

## Using apps other than Messages and Mail

Apple's apps are not the only destinations. A drafted message can go to a third-party messaging app such as WhatsApp, Slack, Messenger or Signal. A drafted email can open in another email app, such as Gmail or Outlook, with both the subject and the body pre-filled.

## Good to know

- **Claude may offer first.** If it determines during a chat that sending a message would be helpful, it suggests this automatically by showing a card or prompt for you to review and act on.
- **Your contacts are out of reach.** Claude does not have direct access to them, so mentioning "my manager" does not let it look that person up in your contacts.
- **Existing mail stays unread.** Claude creates new content only and does not read messages or emails you already have.